**Which files does `render_all.sh` produce?**

In the k12-lesson-differentiation skill from Anthropic's anthropics/k12-teacher-skills repository, the script is run like this:

```bash
bash scripts/render_all.sh differentiation.json "$OUTPUT_DIR"
```

One invocation writes four Word documents: `$OUTPUT_DIR/teacher_plan.docx`, `$OUTPUT_DIR/worksheet_group_a.docx`, `$OUTPUT_DIR/worksheet_group_b.docx` and `$OUTPUT_DIR/worksheet_group_c.docx`. It also writes working files, namely `.html` files and `differentiation.json`. The four `.docx` files are what the teacher sees, and the working files stay in the output directory because later revision turns re-render from them.